**Picking the turn that receives the advisor reminder**

There is a window in an agent run when the executor model has got its bearings but has not committed to a design, and the second assistant turn typically falls in it. Anthropic's Python example for Claude's beta advisor tool injects its reminder to consult the advisor model just before that turn, and only if the executor has not called the advisor yet:

```python
if turn == NUDGE_TURN - 1 and not advisor_called:
    messages.append({"role": "user", "content": NUDGE_TEXT})
```

Here `turn` counts from 1, `advisor_called` tracks earlier calls, and `NUDGE_TEXT` is the reminder. The client-side constant `NUDGE_TURN` names the target turn and defaults to 2.